**What should I save from the bucket registration response?**

*First time using the Admin API for Enterprise Frontier Safeguards customer-owned storage. What comes back?*

Save the `id`, which begins with `estrg_`, because later setup steps use it. The response is an External Storage, Anthropic's record of your bucket in this beta feature. An example for a new Amazon S3 registration:

```json
{
  "type": "external_storage",
  "id": "estrg_01SDCCSbTxrXDpWc1phhtcfK",
  "display_name": "Claude retention",
  "provider_config": {
    "type": "aws",
    "account_id": "111122223333",
    "bucket_name": "acme-claude-retention",
    "region": "us-east-1"
  },
  "status": {
    "type": "pending_configuration"
  },
  "setup_template_version": null,
  "created_at": "2026-10-08T17:00:00Z",
  "updated_at": "2026-10-08T17:00:00Z"
}
```

Besides the ID, the object repeats your `display_name` and `provider_config` and carries `created_at` and `updated_at` timestamps. In this example, `status.type` is `pending_configuration` and `setup_template_version` is `null`.